An online furniture retailer has forty thousand product listings to clean up. Each listing needs several rounds with Claude: read the supplier sheet, look up the dimensions, rewrite the description, then check the result. The developer has started writing a loop around the Messages API that walks the catalogue one listing at a time.

That loop is a valid design, and Claude Managed Agents, which is in beta, is another way to build it. Managed Agents is an alternative to the Messages API for large jobs that repeat the same step across many items, and the catalogue has that shape.

The fit depends on both size and depth. With only a handful of listings, or with one model call enough for each listing, the job falls outside what Managed Agents is aimed at, and the Messages API loop can stay as planned.